Infringement-triage, a skill in the ip-legal plugin of Anthropic's claude-for-legal repository, breaks down two of the secrecy measures that it has Claude review in trade secret matters. Access controls come in three types: technical controls, which are role-based; physical controls, such as doors and badges; and organizational controls, meaning need-to-know limits. Marking refers to confidentiality legends, and the skill names three places where they appear: documents, code and data.